**Why a re-opened session can get no runner**

In a Claude Code self-hosted environment (Team and Enterprise public beta), a user may send a message after the session's on-demand runner has exited and then see the session stay **Queued** or turn **Failed**, or the `spawn-runner` hook may time out. One cause is a leftover workload from the first spawn request. The next request brings a fresh order ID with an unchanged session ID, the hook treats the workload as already existing, and nothing starts, now or on later requests. The culprit is keying on the session ID:

```bash
name="runner-${CLAUDE_RUNNER_SESSION_ID}"
```